Tracing how tokens flow, auditing or inspecting a smart contract, keeping watch on gas, looking into a wallet or a transaction, and getting plain-language answers to onchain questions are jobs proposed for a single Claude connector. Its listing says that one connector serves the major EVM networks for this work. The product is the Etherscan connector, found in the Claude marketplace.